**Q: I'm new to the Anthropic Python SDK. I wrote a JSON schema for repair tickets. Where does it go in the call, and should I also describe the fields in my prompt?**

Pass it in `output_config`, under `format`, with the type `json_schema`. This is the Claude API's structured outputs feature:

```python
import anthropic

client = anthropic.Anthropic()

TICKET_SCHEMA = {
    "type": "object",
    "properties": {"unit": {"type": "string"}, "urgent": {"type": "boolean"}},
    "required": ["unit", "urgent"],
    "additionalProperties": False,
}

def ask_claude(message, max_tokens):
    return client.messages.create(
        model="claude-opus-5",
        max_tokens=max_tokens,
        messages=[{
            "role": "user",
            "content": f"Write a repair ticket for this message: {message}",
        }],
        output_config={
            "format": {"type": "json_schema", "schema": TICKET_SCHEMA}
        },
    )
```

The prompt doesn't need to list the fields, because the schema already does. With Claude Opus 5, a finished reply follows the schema; on models later than Claude 5.5 it might not. Check the response's `stop_reason` for `end_turn` before parsing.